Summarizing a codebase and shipping a patch call for different fine-grained GitHub tokens in Claude Managed Agents (beta). For the summary the session only has to clone the repo, which a Personal Access Token with `Contents: Read` permits. The patch has to be pushed and perhaps turned into a pull request, and a clone-only token does not cover either action. The `authorization_token` on the `github_repository` resource must then carry `Contents: Read and write`.